**Runner version requirements**

The Claude Code self-hosted runner, the process that executes cloud sessions inside your network, requires Claude Code v2.1.224 or later. Serving Claude Tag sessions raises the minimum to v2.1.229. If the deployment uses a self-hosted Agent Proxy, build the runner image with v2.1.352 or later, and for the egress check script add the `iputils-ping` package to the image too. These requirements apply to self-hosted environments, which are in public beta on Team and Enterprise plans.